# Zoom Apps SDK: Questions and Answers

These answers follow the `@zoom/appssdk` API reference in the Zoom plugin for Claude.

**How can an app tell whether the current Zoom client offers a given API?**
It calls `zoomSdk.getSupportedJsApis()`. The returned object has a `supportedApis` array of names such as `'getMeetingContext'` and `'shareApp'`.

**Does In-Client OAuth send the user through a browser redirect?**
No. `zoomSdk.authorize({ codeChallenge, state })` triggers In-Client OAuth without one, and the `onAuthorized` event then fires with `{ code, state }`. A separate method, `zoomSdk.promptAuthorize()`, prompts guest or authenticated users to authorize.

**Are there separate methods to start, pause and stop cloud recording?**
A single Media method covers these cases. `cloudRecording` accepts the action `'start'`, `'stop'`, `'pause'` or `'resume'`. Letting a participant record is a different call, which names the person by `participantUUID`.

```javascript
await zoomSdk.cloudRecording({ action: 'start' }); // 'stop', 'pause', 'resume'
await zoomSdk.allowParticipantToRecord({ participantUUID: 'uuid', action: 'grant' });
```

**What links the app in the main client with the app in a meeting?**
The Communication APIs do. `zoomSdk.connect()` connects to other app instances between main client and meeting, and `zoomSdk.postMessage({ payload })` takes a payload produced by `JSON.stringify(...)`.

**Which views can a rendering context use?**
In the Layers APIs, `runRenderingContext` is given a `view` of `'immersive'` or `'camera'`. Its counterpart, `closeRenderingContext`, is called with empty parentheses.

```javascript
await zoomSdk.runRenderingContext({ view: 'camera' });
await zoomSdk.closeRenderingContext();
```